Mei inherited two services with no written description of their interfaces: one serves an API to other teams, and the other is driven by events. She needs a formal document for each. The Swagger Contract Testing plugin in the Claude marketplace has two skills for the case where no spec exists, and both use a tool called ripwire to work from the code. For the API service, oas-generator generates an OpenAPI 3.x YAML spec from a provider codebase, the provider being the service that offers the API. For the event-driven one, asyncapi-generator generates an AsyncAPI 3.x YAML spec from a service codebase. Mei would use oas-generator for the service without a published OpenAPI spec and asyncapi-generator for the event-driven service.